A printing company checks marketplace content before connecting it, sometimes by repository address and sometimes by uploading an archive. When the address checks were throttled, the developer alternated between the two methods, expecting twice the allowance. The refusals continued.

In the Plugins API for Claude Enterprise, marketplace validation has one limit of 10 requests per minute, shared by `validate_repository` and `validate_archive`. It applies in addition to the organization's limit of 300 reads per minute, since validation counts as a read. Both limits are checked before the request body is read.

The response headers help with pacing. On validation, `anthropic-ratelimit-requests-*` describe the 10-per-minute limit. A `429` is the exception: there the headers describe whichever limit refused the request, which may be the read limit. The developer queues all checks together and waits for `retry-after` seconds after a refusal.